Tamar Park is building a tool server for a video-processing service. One tool runs for minutes and users want to see how far along it is or stop it; another needs to ask the user a question halfway through; and clients should hear when certain data updates.

The MCP TypeScript SDK repository, modelcontextprotocol/typescript-sdk, has a working example for each need under `examples/`, and every one is a runnable server and client pair:

- `streaming` reports progress, sends log messages and handles cancellation in long-running tools.
- `elicitation` asks the user for input in the middle of a call, which is what MCP calls elicitation.
- `subscriptions` notifies subscribed clients when resources change.

Tamar opens `https://github.com/modelcontextprotocol/typescript-sdk/tree/main/examples/streaming` for the long job, and finds the other two under the same `examples/` path. Anthropic's mcp-builder skill links all three from its SDK v2 guide.